**`httpx2.post()` sends the Linked billing refresh**

`httpx2.post()` is the call that Anthropic's Python refresh sample uses to renew a customer's OAuth tokens for Linked billing (Claude Platform OAuth, beta). It posts the request body as JSON to the token endpoint, with an explicit timeout. The `httpx2` package arrives with the Anthropic SDK.

```python
import httpx2  # comes with the Anthropic SDK

TOKEN_URL = "https://auth.claude.com/v1/oauth/token"
REQUEST_TIMEOUT = httpx2.Timeout(10, connect=2)

response = httpx2.post(TOKEN_URL, json=request, timeout=REQUEST_TIMEOUT)
```

Here `request` is the dictionary holding the refresh token and your app's client assertion.